**Q: Our platform has a couple thousand internal tools. I've always assumed a Claude application only works with a small, fixed tool list, so is this a dead end?**

It isn't. A Claude application can scale to thousands of tools through dynamic tool discovery, where relevant tools are found as they're needed. The Claude Cookbook (platform.claude.com/cookbook) shows one way to do this in "Tool search with embeddings", a November 2025 recipe by Henry Keetay. It performs the discovery with semantic embeddings, which match on meaning. The recipe is tagged both Tools and RAG & Retrieval, and a catalog of a couple thousand tools is the scale it was written for.